**Accounts that work with Claude Code in JetBrains IDEs**

Claude Code in JetBrains IDEs accepts either a paid Claude subscription or a Claude Console account. Every paid subscription qualifies: Pro, Max, Ultra, Team and Enterprise. An API key is not required. Signing in happens through a prompt: the first time a user runs the `claude` command, Claude Code asks them to log in.